**Troubleshooting: 400 errors from older Claude models on Amazon Bedrock after an SDK upgrade**

*Symptom.* An application calls a Claude model numbered 4.6 or lower, such as `global.anthropic.claude-opus-4-6-v1`, on Amazon Bedrock's `bedrock-runtime` endpoint through an Anthropic SDK. After the SDK is upgraded to its latest version, requests come back with a 400 error.

*Likely cause.* The newest Anthropic SDK sends API version `2026-10-21` by default, and it does so for Bedrock traffic as well. Models numbered 4.6 or lower don't support `2026-10-21` on Bedrock, so a request to them that carries this version can fail with a 400.

*Fix.* Go back to the SDK version the application was already using, or install the last major version that predates `2026-10-21`. Then pin that version wherever the SDK gets installed, so that a later install cannot upgrade it again.

For the Python SDK, this command holds the package below version 2:

```bash
pip install -U "anthropic[bedrock]<2"
```

For the TypeScript SDK, this one selects major version 0 of the Bedrock package:

```bash
npm install @anthropic-ai/bedrock-sdk@0
```

*The Rust exception.* Pinning is no help in Rust, because every release of the Anthropic Rust SDK dates from API version `2026-10-21` onward. A Rust application that calls models numbered 4.6 or lower instead sets the client's `anthropic-version` header to `bedrock-2023-05-31`. The Rust installation itself is:

```bash
cargo add anthropic --features bedrock
cargo add tokio --features macros,rt-multi-thread
```